During the verification step of linking an AWS account or Google Cloud project, which platforms do for Amazon Bedrock or Claude Models on Google Cloud (Google managed), a question about its purpose may appear in Anthropic's Verification Portal. A later correction could mean contacting Anthropic support. For an account or project that handles traffic for the platform's end customers, the right choice is **Customer use**.